**Applying a decade of innovation know-how to AI**

Deploying AI broadly and strategically across a business can draw on skills built earlier. Anthropic describes one customer doing this: over the past decade the company built an innovation skill set that became a competitive advantage, and it is now applying that know-how to AI deployment. That customer is Travelers, profiled in the Anthropic case study titled "Deepening risk expertise through AI."